**Q: If I configure Claude for Microsoft 365 in the Enterprise Admin Console, everyone is locked to my settings, right? And do prompts get rerouted through the console?**

Neither is the case. A member signs in from the add-in with their Claude account, and the add-in then gets its connection and settings from the Enterprise Admin Console. Prompts still go to your gateway or cloud provider.

The console has two limits as a control. Your settings apply only to members who sign in to this organization, and members can change the connection. For that reason, decide who gets access at your gateway or provider, and don't treat the console settings for Excel, PowerPoint, Word, and Outlook as a lock.